**Q: If a routing rule in Claude for Government moves someone to a different organization, what do they keep and what do they lose? I figured their API keys would be revoked too.**

The keys are not revoked: admin API keys the person created survive a move between Claude for Government organizations, and their account is kept as well.

The move does end their active sessions. They give up their seat and role in the organization they leave. In the new organization they join as a User, or in whatever role that organization's group mappings give them, and they are reseated according to the seats it has available.